A poetry-workshop site has a streaming parser written for the Messages API. Pointed at a Claude Managed Agents session with live previews on, it prints nothing and never marks a reply as finished.

The mismatch is intentional. Event deltas (beta, header `managed-agents-2026-04-01`) use a different wire format from Messages API streaming, so accumulator code does not carry over unchanged. Three things differ:

- The delta type is `content_delta`, while the old parser looks for `content_block_delta`.
- Content blocks have no start or stop events. The first delta for an `index` is what creates its entry.
- The previewed event has no stop event. An `agent.message` gets a single `event_start` followed only by `event_delta` events.

The parser therefore needs a new ending rule. A preview is over when the buffered `agent.message` with the same `id` arrives, or, if that never comes, when `span.model_request_end` does.